A retail chat assistant built on the Claude API now answers more accurately after rounds of tuning aimed at quality. The team still finds the monthly bill high and the replies slow, and a developer proposes reading more failed cases to fix that.

Different workflows suit those concerns. When an eval hill-climb (`/claude-api hillclimb`) had a goal that was neither cost nor latency, and either still matters, the final report names the next step: `/claude-api cost-optimize` for spend or `/claude-api latency-optimize` for speed. Each begins from where the money or the time goes, whereas the hill-climb begins from the eval's failures. The existing eval keeps a role, since both workflows use it to check that quality holds. The retail team can run the workflow for whichever concern is more pressing and watch accuracy with the eval it already has.